The Zoom plugin, a partner-built plugin in Anthropic's knowledge-work-plugins GitHub repository, has a webhooks skill that contains a subscriptions reference (`skills/webhooks/references/subscriptions.md`). The reference explains how to configure Zoom webhook event subscriptions, which send real-time notifications to an endpoint you run. It names four uses: real-time meeting tracking (started, ended, participant changes), automated recording processing pipelines, user lifecycle management, and skill chaining, meaning REST API calls combined with event-driven workflows.